**How do I install our new CA and key on a Docker Compose MCP tunnel, and is there anything to save first?**

Save the old certificate authority (CA) first. On a Claude Enterprise MCP tunnel where you supplied the CA and key, the install command overwrites the files in `data/own-ca/`. Before the first run only, put the old `ca.crt` (`sudo cat data/own-ca/ca.crt`) in your secrets manager alongside the old `ca.key`. Going back requires both, so keep them until the old CA is revoked.

Then run this from the deployment directory, on the first host if you added hosts, with `/path/to` replaced by the new CA's directory:

```bash
sudo install -m 0400 -o 65532 -g 65532 /path/to/ca.crt /path/to/ca.key data/own-ca/ &&
  docker compose run --rm -T setup
```

Setup then issues a server certificate from the new CA.